"I learn faster from something that already runs," a developer at a wind farm company tells her manager. She has to build a tool that condenses the company's land lease agreements for its counsel, and she has spent a morning sketching an approach on a whiteboard without having seen how anyone else put one together.

The Claude Cookbook has what she is after. Its summarization recipe shows an example legal summarization implementation that uses Claude, and it is available at https://platform.claude.com/cookbook/capabilities-summarization-guide. Legal summarization here means having Claude summarize legal documents and extract their key information.

She can read the recipe's example first and then adapt the idea to her own leases. One decision remains hers: no document has a single correct summary, so she needs to identify the specific information that her counsel wants from each land lease.